**Q: I'm new to the Claude API. How do I send Claude a picture and ask a question about it in Python?**

Image input, called vision, goes through the regular Messages API call. Set the user message's `content` to a list of content blocks in place of a single string. One block has the type `image` and carries a `source` describing where the picture comes from. Another has the type `text` and holds your question. Anthropic's Python SDK examples put the image block first and the text after it:

```python
import anthropic

client = anthropic.Anthropic()
response = client.messages.create(
    model="claude-opus-5-6",
    max_tokens=16000,
    messages=[{
        "role": "user",
        "content": [
            {"type": "image", "source": {"type": "url", "url": "https://example.com/image.png"}},
            {"type": "text", "text": "What's in this image?"}
        ]
    }]
)
```